**Q: My tool loop grabs the first tool call from Claude's response, runs it and sends the result. Usually it works, but sometimes the Messages API rejects my next request. Why?**

Check whether those responses held more than one tool call. Claude can put several `tool_use` blocks, each a request to run a tool, into one response. A loop written for a single call reads only the first block and sends back one result. If Claude asked for three tools, two calls never get their results, and the API rejects the request.

Collect every call instead. In Python, with `resp` as Claude's response:

```python
calls = [b for b in resp.content if b.type == "tool_use"]
```

Run all of them and return one `tool_result` block per call, together in the next user message.